Two system prompts for a home-chemistry tutoring app on the Claude API get the same test score, and the team can't choose. Reading the transcripts, they find that one prompt's misses are mostly wrong explanations, while the other's are mostly declined questions. A teammate proposes filing the declines as errors and dropping them.

In an eval, a refusal is a graded outcome and not an error, so it does not belong with timeouts and serving failures in the `errors.jsonl` sidecar. It also should not vanish into one pile of zeros. The runner records refusals as their own metric, so that refusal-zeros, where the model declined, are never summed with capability-zeros, where the model tried and got it wrong. Reported this way, the team sees for each prompt how often it led to a refusal and, separately, how often the answer was incorrect.